"Summarize this PDF", "What does page 5 say?" and "Extract the table from section 3" are requests that need a PDF's content but no visual collaboration, so they belong with Claude's native Read tool. Opening a contract, highlighting terms for review, completing a form, signing a page or adding a stamp call for the live viewer instead. This division is set by the view-pdf skill of the pdf-viewer plugin (anthropics/knowledge-work-plugins), which holds that its viewer exists to display a document and support shared markup rather than to return text.